The path `/mnt/session/outputs/` holds an agent's output files inside the sandbox of a Claude Managed Agents (beta) session. A client reaches those files through the Files API list rather than the path itself. Each file shows up in that list shortly after the agent finishes writing it, which is sometimes a few seconds after the session has gone idle. If an expected file is absent, the client should wait briefly and list again. Any file that does appear in the list has finished uploading.